Each session fired by a schedule in Claude Managed Agents (beta) needs something to begin from, so a deployment can't be defined without an opening event. The developer provides either a message, typed `user.message`, or a defined outcome, typed `user.define_outcome`. One such event is the minimum, and it belongs in the deployment's `initial_events` list.